After staging, a business owner needs to see what is queued and to know that the posts will publish automatically but can be cancelled or edited in HubSpot before their send time. Claude delivers this as a table (date, channel, first 60 caption characters, status) built from `GET /marketing/v3/social/posts?status=SCHEDULED&campaignId=<campaign_id>`, together with a link to the campaign:

```
https://app.hubspot.com/content/{portalId}/social/campaigns/{campaign_id}
```

The queue verification step comes from the social-content-engine skill in Anthropic's Small Business plugin.